**Q: `startMeeting` in the Zoom Meeting SDK React Native wrapper: required fields?**

There are two, `userName` and `zoomAccessToken`. The Zoom plugin, a partner-built Claude plugin in Anthropic's `knowledge-work-plugins` repository, lists them as required under "Start config highlights" in its Wrapper API Reference for the React Native package.

Three further fields are named there as optional for the start config: `meetingNumber`, `vanityID` and `inviteContactId`. A meeting number is therefore not among the things that the start config demands. The config object goes to this method, which returns a promise that resolves to a number:

```ts
startMeeting(config): Promise<number>
```